The Motherboard connector for Claude supports citations, according to its listing in Claude's marketplace: every answer can cite the exact record, SOP (standard operating procedure) or document page it came from. The citation comes with a link back to Motherboard, the service knowledge platform for field service teams that holds the company's tickets, equipment records, procedures and manuals.